Tool List Changed Notification and Resource Updated Notification

Tool List Changed Notification is the Model Context Protocol (MCP) message sent when the available tools change. Resource Updated Notification is the one sent when resources are modified. Each is a notification message, the MCP category for one-way JSON messages that inform about an event, so the side that receives either of them is not required to respond.